`NOT_EXECUTED` is the constant in which Anthropic's example loops for the beta browser toolset (Python and TypeScript SDKs) store the reply to a skipped call. A call is skipped when an earlier call in the same turn has failed. The text is fixed and must match exactly:

```python
NOT_EXECUTED = "Not executed: an earlier action in this turn failed."
```

The string goes in the `content` of the skipped call's `tool_result`. That block also sets `is_error` to true and includes the `toolset_name` taken from the call it answers.